Three chores of custom tool handling in Claude Managed Agents can be handed to the Go SDK: executing allowed calls, returning their results, and reconnecting. Confirming paused calls and displaying what the agent says cannot be handed over, so a program that uses the helper still needs its own loop over the session's events, running at the same time. The helper is the session tool runner, obtained from `client.Beta.Sessions.Events.NewToolRunner`. An older version of it can run a denied call, so the latest SDK is the one to install.